**Donor information in a nonprofit's Claude account**

Donor data, such as names and giving history, is allowed in a nonprofit's organization Claude account on the Team or Enterprise plan. The condition is that the use stays within the organization's own AI use policy, the short written document that tells staff what is encouraged, what needs a conversation first and what is off-limits. Most client information is treated on the same terms. Health details, disability details and immigration status follow stricter guidance, and the organization stays responsible for the laws that apply to its data.